A team whose API key lives outside the organization's Default workspace has one extra step before it can click through to a running Claude Managed Agents session. It needs the workspace's ID, and the response from creating a session does not include it. The team copies the ID from the Console URL bar or keeps it as a config value, since `default` works only for Default workspace keys. With the ID in place of `{workspace}`, the live view, an alternative to parsing events, opens at `https://platform.claude.com/workspaces/{workspace}/agents/sessions/{session.id}`.